System message delivery is the more effective placement for the slow-command reminder, the text that tells Claude Opus 5.6 to make slow tests, builds, and scripts finish sooner without skipping checks. Sent that way in Anthropic's testing, it lowered average time by about 15 percent, kept quality similar, and raised cost slightly. Moving the identical wording into the system prompt was less effective, with an improvement of about 8 percent.